Preparing a talk for his local Ruby meetup, Callum wants a slide on how Ruby developers came to call Claude. He vaguely remembers that a community developer had a library for this before Anthropic's own, and he wants to credit the right person and explain why the package has such a simple name.

The person is @alexrudall on GitHub. The Anthropic SDK for Ruby, which provides access to the Claude API from Ruby applications, is distributed as the gem `anthropic`, and @alexrudall donated that gem name. The project also thanks @alexrudall for giving feedback and for paving the way by building the first Anthropic Ruby SDK. Callum's slide can therefore state three contributions: the first Ruby SDK, the feedback, and the donated `anthropic` name.